To have the Claude API summarize an agent's history once input passes 180,000 tokens, a developer supplies a beta name and one context edit with an `input_tokens` trigger. The Claude Cookbook example published March 20, 2026 passed both to `run_research_session`, a Python helper defined in that notebook, with `RESEARCH_TASK` as the agent's task:

```python
COMPACTION_TRIGGER = 180_000
compaction_run = run_research_session(
    RESEARCH_TASK,
    betas=["compact-2026-01-12"],
    context_management={
        "edits": [
            {
                "type": "compact_20260112",
                "trigger": {"type": "input_tokens", "value": COMPACTION_TRIGGER},
            }
        ]
    },
    max_turns=12,
    label="compaction",
)
```

Trigger values start at a minimum of 50K tokens. The edit that does the summarizing is `compact_20260112`, listed under `edits` in `context_management`.